# Worked example: getting Cowork running on an arm64 Debian 12 machine

Priya has an arm64 computer with a minimal Debian 12 image and wants Cowork, the part of the Claude desktop app that handles longer agentic work. The Linux app is in beta.

Her first check is eligibility. The app requires a Debian-based distribution, specifically Ubuntu 22.04 or later or Debian 12 or later, on x86_64 or arm64. Her machine qualifies. On a different Debian-based distribution meeting those requirements, the app might work but would not be officially tested.

With the app installed from Anthropic's apt repository, she types `claude-desktop` in a terminal. Choosing **Claude** in the application launcher would do the same. Her company uses SSO, so she signs in through it, as she would on macOS or Windows. A claude.ai subscription is the other standard route.

Cowork reports "Cowork requires QEMU", because her minimal image skipped recommended packages. She runs the `apt install` command that it shows. On arm64, the needed packages are `qemu-system-arm`, `qemu-efi-aarch64`, and `virtiofsd`. An x86_64 machine would need `qemu-system-x86`, `ovmf`, and `virtiofsd`, and on Ubuntu 22.04, which has no `virtiofsd` package, the app would fall back on its bundled copy.

The running app doesn't register the new packages, since it evaluates Cowork's requirements a single time, when it launches. Priya therefore has to restart it. She also joins the `kvm` group:

```bash
sudo usermod -aG kvm $USER
```

That change calls for logging out and back in, which she does before opening the app again.